**Haiku for a browser agent? And is Opus 4.8 still okay?**

*One service of ours is pinned to `claude-opus-4-8`, and I'd like to try Haiku for another. Do either work with the SDK browser toolset?*

Both can, provided the Haiku model is `claude-haiku-5-5`. The browser and computer toolsets in Anthropic's Python and TypeScript SDKs (beta) support these models from the Opus, Sonnet and Haiku families:

- Opus: `claude-opus-5-6`, `claude-opus-5-5`, `claude-opus-5`, `claude-opus-4-8`
- Sonnet: `claude-sonnet-5-6`, `claude-sonnet-5-5`, `claude-sonnet-5`
- Haiku: `claude-haiku-5-5`

Your pinned `claude-opus-4-8` is on the list. The ID goes in the `model` parameter when you create the tool runner, through `client.beta.messages.tool_runner` in Python or `client.beta.messages.toolRunner` in TypeScript. Several Fable and Mythos models are supported as well.